Greta, who administers an agent platform for a design studio, approved a brand-guidelines workflow in March. She notices that one of its reference files was first downloaded weeks later and asks how her approval could cover a file nobody had fetched.

The answer lies in SEP-2640, the MCP Skills Extension proposal (created 2026-04-23, status Final). Hosts retrieve a skill's files lazily, only when needed. Content-bound approval binds to the skill entry's `resources` set, the complete list of `{uri, digest, size}` triples, and not to retrieved bytes. A file fetched long after approval is verified against that set when it is read, and content that fails the check must not be used. The platform has no need to download everything at approval, which hosts MUST NOT do anyway. A skill whose `resources` is `"dynamic"` publishes no digests and cannot be content-bound.